During code review, Farid, a contractor for a shipping company, spots an edge case: what if the function screening Claude Code extensions errors after it has already handed the event onward?

The fail-closed `.catch` handler of a Claude Code policy mod covers it. A policy mod checks other mods (plugins that run code inside Claude Code) in a `plugin.register` hook, where calling `next` passes the event on. This JavaScript handler runs when the check, `checkMod`, throws:

```javascript
on('plugin.register', checkMod).catch(async ($, e, next) => {
  if (e.tier !== 'user') return next(e)
  if (e.provides && !next.called) return next({ ...e, provides: { ...e.provides, modules: [] } })
  return { refuse: 'Acme policy check failed, so this mod was not loaded' }
})
```

If `checkMod` already called `next`, the `!next.called` test fails, so a user's mod gets `refuse` with the reason text. On v2.1.326 or later, which `e.provides` requires, `refuse` keeps the whole plugin out. A check exceeding its time limit isn't reliably handled here.